To check that an Access Transparency event sits in an organization's transparency log (beta), a verifier needs a proof for the event's position. The position goes in `leaf_index`, which is mandatory and must be an integer no lower than zero; the string `organization_id` may be left out. With curl, for the event at index 41:

```bash
curl --fail-with-body -sS -G \
  "https://api.anthropic.com/v1/compliance/transparency_log/inclusion" \
  --data-urlencode "leaf_index=41" \
  -H "x-api-key: $ANTHROPIC_COMPLIANCE_ACCESS_KEY" \
  -H "anthropic-version: 2026-10-21"
```

This is the Compliance API's inclusion proof endpoint, `GET /v1/compliance/transparency_log/inclusion`.